A real-time view of the books is one of the things promised to users who connect Claude to their general ledger through a plugin in the Claude marketplace. The reason given for that view is that the system works from live data rather than from synced snapshots. Both the promise and the reason come from the marketplace listing for Rillet.